# When Claude asks before acting in Microsoft 365

The Microsoft 365 connector is an Anthropic-hosted integration that gives Claude access to Outlook, SharePoint, OneDrive, and Teams through user-delegated permissions. Among the safeguards built into its write tools is a confirmation step. In chat and in Cowork, Claude asks the user to confirm before it does any of the following:

- sends or forwards an email
- sends a Teams message
- creates, changes, deletes, or responds to a calendar event
- sets an automatic reply

This confirmation applies outside two modes, "Automatically approve" and "Skip all approvals."

In "Automatically approve" mode, those same actions can go ahead with no prompt. Two things can still stop them for approval: an automated check that flags the action as risky, or a requirement from the user's organization. The automated check can miss risky actions. A person who wants to approve each one can use Manual, or set the tool's permission to "Always ask" if that option is available.

Always allow is the per-tool choice that removes the prompt. On Free, Pro, Max, and Ultra plans, outside "Automatically approve" mode, Claude asks by default, and each user may pick Always allow for any of these tools. From then on, Claude uses that tool without asking that user. Team and Enterprise plans have additional limits on who can make this choice.

Cowork adds a condition of its own. There, users can select Always allow for these tools only when the organization setting **Allow "Always allow" for connector tools** is on.